**We keep a long-lived `agent/shared` branch. Is its history safe?** Our self-hosted Claude Managed Agents settings have `refs/heads/agent/` in `git.allowed_push_refs`, and I believed that list permitted ordinary pushes only.

That belief is mistaken. Every branch that `git.allowed_push_refs` allows is also open to force pushes from an agent, and a force push can erase the branch's history. Your entry ends in `/`, so it covers all branches under `agent/`, which includes `agent/shared`. The self-hosted server can't be your safeguard here, since the Git host is the only place where a force push can be blocked. Set up protection for `agent/shared`, and for any other important branch the list covers, on the Git host itself.